**Interview questions for a Claude API engineer, with model answers**

**1. A Claude application has two failures: tool calls arrive with malformed inputs, and the final answer does not parse as the expected data. Which feature addresses each?**

Both belong to structured outputs, the feature for guaranteed schema conformance that launched in beta on November 14, 2025 for Claude Sonnet 4.5 and Claude Opus 4.1. It had two modes. Strict tool use gave validated tool inputs, which answers the first failure. JSON outputs gave structured data responses, which answers the second.

**2. How could a developer stop computing the input size before asking for the longest possible response?**

The stop reason `model_context_window_exceeded` was introduced on September 29, 2025 for this case. A stop reason reports why a response ended, and this one allowed a request for the maximum possible tokens with no calculation of input size beforehand.

**3. You find `clear_thinking_20251015` in a codebase. What is it?**

It identifies thinking block clearing, a part of context editing. Context editing is the feature that manages conversation context automatically, and it gained this capability on October 28, 2025 so that thinking blocks could be managed automatically too. The date inside the identifier differs from the date of the announcement.

**4. A manager asks how much engineering time the move to the Claude brand required. What do you say?**

No code changes were needed. When Anthropic unified its developer offerings under the Claude brand on September 16, 2025, naming and URLs across the platform and documentation were updated, while API endpoints, headers, environment variables, and SDKs remained the same. Existing integrations continued to work as they were.